**The four tools of the Claude Academy connector, compared**

The Claude Academy connector lets Claude reach Anthropic's learning site, Claude Academy, through 4 read-only tools. The content they cover is in English. Two of the tools help locate material, and two handle a single item.

| Tool | Job | Detail to remember |
|---|---|---|
| `search_academy` | Searches courses, lessons, tutorials, and use cases | Has filters for kind and product |
| `list_content` | Lists what is published | Includes individual lessons only on request |
| `show_content` | Shows one item | Uses a card where the app supports it |
| `get_content` | Returns one item's text, or a course's summary, objectives, and lesson list | Quizzes and members-only lessons don't return their full text |

**Searching versus listing.** `search_academy` looks through all four kinds of material and can be narrowed to one kind or one product. `list_content` reports what Claude Academy has published, and it leaves individual lessons out unless they are asked for.

**Showing versus getting.** Both `show_content` and `get_content` deal with one item at a time. The first displays it, as a card (an interactive view that is read in place) where the app has that support. The second returns text. When the item is a course, `get_content` gives back an outline in three parts: the summary, the objectives, and the list of lessons. Quizzes and members-only lessons are the exceptions, since their full text is not returned.